**Querying MongoDB directly from an agent's bash tool**

A MongoDB connection string given to a cloud sandbox in Claude Managed Agents would end up in session history, so letting the agent reach the database from bash suits only a sandbox hosted on your own infrastructure. In that self-hosted case, `MONGO_URI` can be a normal container env var, the `pymongo` Python client can live in the sandbox, and the agent can run queries itself through its bash tool. The Claude Cookbook's MongoDB Atlas fraud-review recipe (June 22, 2026) names this arrangement Path B, in-sandbox pymongo.